To stop weekend runs from stalling, someone on a school-bus routing team added a shortcut to the Java service: whenever the assistant stops to ask permission, say yes. The runs finish now, and no human has seen a single one of those questions.

That shortcut is the pattern to avoid in Claude Managed Agents. Under the `auto` permission policy (Java SDK 2.63.0 or later, set with the beta class `BetaManagedAgentsAutoPolicy`), a tool call can pause for approval. The application's event-streaming loop, the code that reads the session's events, is what answers the pause. It should never answer `allow` to every paused call. When nobody is watching the run, as on these weekends, the correct answer is `deny`. The team replaces the blanket yes with `deny` for unattended runs and lets a dispatcher decide on paused calls during staffed hours.